A contractor's engagement at an architecture practice has ended. The practice's admin script logged him out of its Claude Enterprise organization on every device, but ten minutes later he was back in.

The Admin API's sign-out operation (in beta), `POST /v1/organizations/users/{user_id}/sign_out`, did what it is meant to do. It ends the member's sign-in sessions, trusted devices, and OAuth tokens for the organization. The person remains a member and can sign in again right away.

Keeping someone out takes a different step. The script can remove him, using a key with the `write:members` scope:

```
DELETE /v1/organizations/users/{user_id}
```

Alternatively, if the organization requires single sign-on, the practice can disable his account in its identity provider. Where that provider manages membership through SCIM provisioning, the removal call returns 400.